At a growing logistics company, an administrator named Hana notices that teams route their requests for Claude through one engineer's account. What Claude can reach depends on that person's setup, and things stall when he is on leave. She wants one assistant that belongs to the company, with access she decides.

Claude Tag, a Claude Code integration, is built for shared team access. It runs `@Claude` as the organization's shared identity rather than as one individual, and the access it has is configured by an admin. Hana would set what `@Claude` can reach, and the teams would use that common identity.

Claude Tag is offered on Team and Enterprise plans, so Hana should confirm that her organization is on one of those two before planning the change.